To find the animations of a particular ASCII pet in Anthropic's claude-desktop-buddy firmware, a developer looks for that species' own file, which carries seven animation functions and lives in `src/buddies/`. The dispatch among ASCII species, together with the helpers for rendering, is in `src/buddy.cpp`. The desk pet's loop, its state machine and its UI screens are in `src/main.cpp`.

```
src/
  main.cpp
  buddy.cpp
  buddies/
```